**Getting a vanished log back after a failed upgrade**

Nothing left to read after a failed Kubernetes upgrade of self-hosted Claude Managed Agents doesn't end the investigation. Start `helm upgrade` once more, and look at the output of the database schema change before Helm finishes waiting. Timing matters because the Job that performs the change can take its log with it when it stops retrying. The same habit of reading during Helm's wait applies to rollbacks. The output in question is the migration log, printed by `kubectl -n cma-server logs job/$server-migrate` with `$server` set to the server Deployment's name.